Fourteen tools appear on the Claude marketplace listing for one weekly planner plugin. Two names begin with "add": `add_fixed_events` and `add_tasks`. Three begin with "get": `get_changes`, `get_context` and `get_plan`. Three end in "block": `explain_block`, `move_block` and `pin_block`. Two begin with "update": `update_settings` and `update_task`. The remaining four are `complete`, `find_items`, `list_tasks` and `manage_categories`. The plugin that provides this set is Goony, which plans a user's week from a chat with Claude.